A freight dispatch assistant looks up a shipment, then a carrier, then answers. Its developer wants Claude to pause over each lookup, work out what it means, and decide on the next move deliberately.

With adaptive thinking turned on in the Claude Messages API, a system prompt can ask for this reflection between tool calls. Adaptive thinking is the mode in which Claude reasons in thinking blocks before acting. A Python request to claude-opus-5-6 combines the two:

```python
SYSTEM = (
    "After each tool result, reflect on what it shows and "
    "plan your next step before you act."
)

response = client.messages.create(
    model="claude-opus-5-6",
    max_tokens=16000,
    thinking={"type": "adaptive", "display": "summarized"},
    system=SYSTEM,
    tools=[get_record],
    messages=messages,
)
```

`get_record` is the lookup tool's definition and `messages` is the history. The developer passes the same `system` value on every request in the loop.